**Worked example: reading Claude API traffic from a self-hosted Claude Managed Agents server**

Suppose a self-hosted Claude Managed Agents server uses the Claude API as its inference provider, the service that answers model calls. `ANTHROPIC_BASE_URL` names a company proxy, and an engineer is studying the server's requests.

She starts with a model call. Its body holds the conversation so far: prompts, tool inputs and tool results. It also has up to three headers, which arrive at the proxy because `ANTHROPIC_BASE_URL` points there:

| Header | Identifies |
| --- | --- |
| `anthropic-managed-agents-session-id` | The session that the call serves |
| `anthropic-managed-agents-agent-id` | The agent of that session |
| `anthropic-managed-agents-environment-id` | The environment of that session |

Her server created these IDs. They contain no names and no content, though each one encodes the moment of its creation. Anthropic can use them to attribute usage to a particular session, agent or environment. She looks for a switch to disable them, and there is none. They would disappear only under a different inference provider, where the server never sends them.

A second kind of request is the credential check. With the Claude API as provider, the server confirms at startup that its credential for model calls is valid, then repeats the check every 60 seconds. At that interval, ten minutes of running produces about ten checks. They perform no inference and include none of the three headers. To change how often they occur, she would set `health.check_interval`.